**I habitually run `git push -u`. Is that safe while Claude Code's /steward is watching my pull request?**

Not if you want the watch to continue. A watch is Claude's ongoing work on your pull request, started by `/steward` or after `/ship`'s review, and it ends when you change git's settings. Both `git push -u` and `git branch -u` do that. To push your own commits without ending it, spell out the remote and the branch:

```bash
git push origin <branch>
```

Holding commits back locally doesn't keep them off the pull request: commits that you haven't pushed can go up with Claude's next push.